# Design Note: Carrying Agent Knowledge Across Sessions with the Memory Tool

**Problem.** Our agent on the Claude API analyzes documents over several sessions. Findings from one session have to be available in the next, and we do not want to keep all of them in active context.

**Decision.** We will use memory, the context engineering strategy in which an agent takes structured notes in persistent external storage. Those notes let it track progress across tasks and sessions while the context window holds less.

**Why the first-party feature.** Anthropic's API ships a memory tool, along with server-side compaction and context editing, the feature that includes tool-result clearing. Since all three strategies have first-party implementations, adopting them does not require us to build orchestration infrastructure.

**Our part of the work.** We follow the approach of the Claude Cookbook on context engineering (published March 20, 2026, run with `claude-sonnet-4-6`). The developer implements a memory handler backed by files, and the model drives that handler itself. The intended result is that a second session picks up from the point where the first ended. As developers, we can also guide what the agent writes to `/memories`, and we plan to steer it toward findings and progress on the current analysis.

**Precedent.** Claude Code handles cross-session persistence in production with two complementary memory systems, and it uses compaction for long conversations.

**Out of scope here.** Two in-session problems have their own strategies. Compaction distills a long conversation into a summary, and tool-result clearing drops old tool results that can be retrieved again. We will evaluate both separately.